The `/fast` command toggles fast mode, Claude Code's higher-speed and higher-cost configuration for supported Opus and Fable models. After running it, press Space to switch between on and off, then press Enter to confirm. The VS Code extension offers a **Toggle fast mode** command for the same purpose. On Google Cloud, meaning Agent Platform or Claude Models on Google Cloud (Anthropic managed), both `/fast` and the `fastMode` setting work differently and have their own instructions.